# Three metric tables for a published Claude directory connector

An organization that publishes a remote MCP (Model Context Protocol) server in the Claude connector directory can study its traffic in the developer portal at claude.ai/directory/manage. The **Overview** and **Usage** tabs include three detailed tables, and each one cuts the traffic along a different axis: time, client product, or tool.

The **error breakdown** is organized by time. It reports 1-day, 7-day, and 30-day windows, and for every window it gives total calls, the overall error rate, tool versus request error rates, HTTP 4xx and 5xx rates, and the top error types. A request error is a failure at the request level, such as a 5xx response or a timeout. A tool error is an MCP tool result returned with `isError: true`.

**Usage by product** is organized by where the call originated, for example claude.ai, Claude Desktop, Claude Code, or Cowork. Each row holds 7-day calls, an error rate, and latency at the p50, p95, and p99 percentiles. The set of Claude surfaces shown is fixed, and Anthropic's internal monitoring traffic is left out.

**Usage by tool** is organized by tool. It lists the server's top 15 tools by call volume, with 7-day calls, the overall error rate, and the tool-result error rate for each.

All of these metrics are in beta. They are computed daily and can lag by up to 24 hours. Sparse data is omitted: time windows with fewer than 5 calls, per-tool rows with fewer than 5 calls, and per-product rows with fewer than 50 calls. Call totals, error rates, and latency are measured at Anthropic's HTTP connector proxy, so a server reached only over the legacy WebSocket transport has none of that data. Custom connectors and local servers packaged as desktop extensions don't appear in the dashboard.